The ticket at a car-wash membership service reads, "Attach our AWS KMS key to the loyalty-offers workspace today, update the policy next sprint." The key's policy was narrowed earlier and names only the support-chat workspace.

That plan has the steps backward. In a workspace-limited key policy for Anthropic CMEK (your own AWS KMS key used with Claude Platform), the allowed workspaces are listed by compartment ID:

```json
"StringEqualsIfExists": {
  "kms:EncryptionContext:anthropic:compartment_uuid": ["<COMPARTMENT_UUID>"]
}
```

A workspace whose compartment ID is absent from this list can't use the key. The loyalty-offers ID therefore belongs in the policy before the key is attached to that workspace. The developer selects loyalty-offers on the Data retention page in the Claude Console, copies the **Compartment ID** under **Encryption key**, adds it alongside the support-chat ID, saves the policy in AWS KMS, and attaches the key afterward.